`iam.gke.io/gcp-service-account` is the annotation that binds a Kubernetes ServiceAccount to a Google service account on Google Kubernetes Engine (GKE). With GKE Workload Identity enabled on the cluster, this binding lets pods obtain Google-signed identity tokens for Workload Identity Federation (WIF) to the Claude API:

```yaml
apiVersion: v1
kind: ServiceAccount
metadata:
  name: inference-worker
  namespace: prod
  annotations:
    iam.gke.io/gcp-service-account: inference-worker@my-project.iam.gserviceaccount.com
```